The developer of a language-tutoring chatbot is considering having Anthropic hold each lesson's conversation, and asks where that content would sit and when it would disappear.

Message threads, used by sending `thread` to `/v1/messages` on the Claude API, hold a thread's contents: the conversation, the system prompt and the tools. These contents stay in memory, encrypted under a server-managed key, and are never written to durable storage. Deletion happens no more than 1 hour after the thread was last used.

Short as that window is, message threads are not eligible for zero data retention (ZDR, Legacy or EFS) and are not eligible for HIPAA readiness. The effect is confined to threads: using them does not affect use of other ZDR-eligible features, such as ordinary Messages API calls elsewhere in the tutoring app.